`RTMSManager.on('chat', ...)` is the event handler for in-meeting chat messages in Zoom RTMS, as shown in the RTMS media types reference of the partner-built Zoom plugin in Anthropic's knowledge-work-plugins repository. The callback destructures three fields from each event: `text`, `userName` and `timestamp`. In the plugin's example, the handler first writes the message to the console with a `[Chat]` prefix and then passes the sender's name and the message text to `saveChatMessage`.

```javascript
RTMSManager.on('chat', ({ text, userName, timestamp }) => {
  console.log(`[Chat] ${userName}: ${text}`);
  saveChatMessage(userName, text);
});
```